A translation agency's server saves incoming Claude Managed Agents notifications to a queue and checks their authenticity in an hourly batch. Nearly all of them are refused at that point, and a teammate offers to write a custom checker that accepts them.

The refusals come from `client.beta.webhooks.unwrap()`, the Anthropic SDK method for Managed Agents webhooks, working as intended. It does three things: it verifies the signature, it rejects payloads more than about 5 minutes old, and it returns the parsed event. A delivery that has waited most of an hour is past that limit.

Hand-rolled verification is the wrong repair. The agency should call `unwrap()` in the request handler as the delivery arrives, passing the raw body and untouched headers, and queue the slow work afterwards. Outside Python, look up the `beta.webhooks.unwrap` binding for that SDK language and use it the same way.